MVB Bank's document-reading digital worker, an automation built on Claude, accepts a loan file in any digital format. It finds the information a process needs, even when the document labels that information differently. If its confidence falls below a set threshold, a person checks the result before anything moves. Next, a robotic process automation (RPA) worker enters the data into the bank's system, and a person reviews the output. Anthropic's case study on MVB Bank describes this sequence.